Comparing an Anthropic organization's rate limits with those of one of its workspaces takes two reads from the Claude Admin API. In Python, the workspace side is `client.beta.organization.workspaces.rate_limits.list(workspace_id)`. The organization side, served by `GET /v1/organizations/rate_limits`, is `client.beta.organization.rate_limits.list(model=..., group_type=...)`. On API version `2026-10-21` the `group_type` query parameter is unchanged, but responses drop the `group_type` field in favor of `group.type`.